**Q: Any security impact from MCP's SEP-2596?**

None was identified. SEP-2596, created 2026-04-17, is a governance change to the Model Context Protocol that defines how features are deprecated and removed. It adds no protocol surface, transport, authentication flow or trust boundary. It does have an indirect benefit: the project gains a predictable way to retire features later found to be unsafe, through the Expedited removal clause. That clause lets Core Maintainers shorten the twelve-month minimum window for an active security risk, meaning a vulnerability with a published advisory or documented in-the-wild exploitation and no in-place mitigation. The shortened window must still be at least ninety days.